`planned_qty` and `actual_qty` hold output against plan on the claude-for-manufacturing pulse day record, with `actual_qty` counting good output. Each is an object mapping a unit to a number, and quantities are never summed across units. `planned_qty` is null when the planning export is missing, and `actual_qty` is null when the production export is missing. The required boolean `output_provisional` is true when any match behind these totals rests on a normalization nobody has approved.

```yaml
planned_qty: { each: 1530, box12: 520 }
actual_qty: { each: 1502, box12: 509 }
output_provisional: true
```